**Our designer wants Inter and a bigger logo on the "Link your Claude organization" button. Is either allowed?**

Neither is. The Claude buttons for Claude Platform OAuth, meaning the sign-in button and the Linked billing button, share one design, and you may change only two things about how it looks: its overall size, and whether you show the light or the dark version. The font stays as specified, so Inter is out. The colors stay too, and so does the logo's size compared with the words, which rules out enlarging the logo alone. To get a bigger logo, enlarge the whole button so that the words grow with it.

Claude Platform OAuth is a Beta Service: its behavior can change during the beta, and it might not be suitable for production use.